**Locating a subagent's kept worktree**

After a subagent that worked in an isolated worktree finishes, Claude Code may keep that worktree, and a TypeScript Agent SDK app can then look up where it is. The `Agent` tool's result with `status: "completed"` supplies the location, and adds the branch name when git was used to create the worktree. Either value can be missing, so both are typed as optional strings. On `AgentOutput` the location is `worktreePath` and the branch is `worktreeBranch`.

```typescript
// out: AgentOutput
if (out.status === "completed" && out.worktreePath) {
  console.log(out.worktreePath, out.worktreeBranch);
}
```